Deploying AI agents and operating them at scale is one of the needs covered in Anthropic's financial services guide to building autonomous AI agents. Among the services that it says support agentic development on AWS, beyond Claude and Amazon Bedrock, the guide assigns this job to an offering that it labels IaaS, meaning infrastructure as a service. That offering is Amazon Bedrock AgentCore.